CLAUDE.md files, according to Anthropic's November 2025 guide on them, address a repetition problem in working with AI coding agents. Without persistent context, a developer ends up explaining the same architectural decisions, testing requirements and code style preferences at the start of every conversation. The guide says the problem compounds as a codebase grows. A CLAUDE.md file is a configuration file that Claude Code incorporates into every conversation automatically.